**This is a strange one. While my Flutter app initializes the Zoom Video SDK, the screen shows a success message but my code handles it as a failure. What's going on, and how do I fix it?**

The Flutter troubleshooting guide in the Zoom plugin for Claude describes this symptom as contradictory status in the UI, and its example matches yours: success text treated as failure. The recommended fix is to normalize your success checks against two things, the SDK constants and the success strings that are returned. In practice, review the code that decides whether initialization worked and make it accept success in either form, instead of comparing against only one of them.